A product lawyer who answers the review-process questions without supplying an existing framework or past reviews can come away with a document to circulate, maintain or give to a new hire. In that case only, Claude is instructed to offer to turn the captured review categories, risk calibration and house format into a standalone launch review framework. The offer comes at the end of Part 2 of `cold-start-interview`, the setup skill in the product-legal plugin of Anthropic's claude-for-legal repository.